The contributing guide of the partner-built Zoom plugin for Claude, in the anthropics/knowledge-work-plugins repository, gives a reason for each task that needs human review when an AI assistant helps write a skill. For technical accuracy, its reason is that "AI may hallucinate APIs or features." For real-world gotchas, meaning common mistakes and limitations, the guide says the knowledge "Comes from actual development experience."